Months ago, someone gave the shared client of a genealogy site a custom time limit. Now its long family-history narratives, requested with `max_tokens` at 30,000 and no streaming, occasionally fail with no response at all.

```typescript
const client = new Anthropic({
  timeout: 60 * 1000 // milliseconds, for each attempt
});
```

That setting has a side effect. The Anthropic TypeScript SDK normally throws an `AnthropicError` instead of sending a non-streaming Messages request whose `max_tokens` exceeds 21,333. Any `timeout` value turns this check off, whether it is set on the client or on one request.

Bypassing the check is a last resort for code that can neither stream nor lower `max_tokens`. Some networks might drop idle connections, which can make a long non-streaming request fail or time out without a response. This site can stream, so `client.messages.stream()` followed by `finalMessage()` is the better fit.